A communications officer revised the agency's style guidance, which staff get in Claude Desktop from a single `.skill` file uploaded last spring. She looks for a version number to bump and wonders whether to delete the old upload first.

Claude for Government handles both for a skill that was added on its own. Such a skill is stored as a plugin with the `name` from its `SKILL.md`. To change it, she unzips the `.skill` file, edits the files, and zips the folder that holds `SKILL.md`, leaving `name` unchanged.

An administrator then opens the **Plugins** card under **Settings > Config**, clicks **Add plugins**, and uploads the changed file. Because `name` in `SKILL.md` is the same, the upload replaces the plugin that holds the skill and sets a new version automatically. Full plugin packages differ: each upload of those should be given a new `version` in its manifest.